**Pointed `claude plugin validate` straight at `.claude/skills` and got an error with nothing checked. That folder is a symlink. Related?**

Yes, the link is the cause. If the `skills`, `agents`, or `commands` directory you pass to `claude plugin validate` is itself a symlink, Claude Code reports an error and checks nothing in it. The same happens when its parent `.claude` directory is the symlink.

Name the real directory instead. For example, if `.claude/skills` links to `shared/skills`, run:

```bash
claude plugin validate shared/skills
```

That directory is named `skills`, so with no manifest present Claude Code validates the files inside it. This case differs from links found inside the directory you name, which are left unread with a warning and not an error.